Before dawn, a hot-air balloon operator's staff page turns a pilot's typed launch site into a conditions check. The page gives Claude Haiku 5.5 several functions, but this step must always run the weather one. The developer currently resends the request until the right call turns up.

The Messages API can name the call outright. Set `tool_choice` to type `tool` and give the tool's name:

```json
{
  "tool_choice": { "type": "tool", "name": "get_weather" }
}
```

Two conditions apply. The model has to accept forced calls, as Claude Haiku 5.5 does; Claude Opus 5.6, Claude Sonnet 5.6 and Claude Fable 5.2 are among the models that return a 400 error. The request also can't use manual extended thinking (`thinking: {"type": "enabled"}`), which rules out forcing on every model. In either of those cases, use `auto` and tell Claude in the prompt when to call `get_weather`.